**Plugin-level `content_scan` during a wait**

The `content_scan` field on a plugin object (`contentScan` in the Java and PHP SDKs, `ContentScan` in C# and Go) says nothing about a version that is stored but still waiting for its scan. The plugin's `updated_at` is also unreliable here, since storing the waiting version might leave it unchanged. In the Claude Enterprise Plugins API, the scan result for the waiting version is found on the version itself, normally the newest one:

```
GET /v1/organizations/plugins/{plugin_id}/versions/{version}
```